Attention is a connector listed in the Claude marketplace under the line "Search, analyze, and act on client conversations." A connector links Claude to an outside service, and this one links it to Attention. Once it is added, a user can search their sales conversations, analyze them and take action on them directly from Claude. The listing refers to the same material as both client conversations and sales conversations.